Nadia maintains a recipe-scaling app with a Go backend and a TypeScript web client. Whenever she wants an assistant's help calling the Claude API, she pastes SDK snippets into the chat so that it answers in the right language.

The `claude-api` skill, an open-source Agent Skill that supplies Claude with API and SDK reference material, removes that chore. It works out the language by examining project files: `go.mod` signals Go, `tsconfig.json` signals TypeScript, and `requirements.txt` signals Python. It then loads the documentation that matches.

Because Nadia's repository holds more than one language, Claude asks which one applies. She answers Go for the backend work. In a project written in one supported language, detection is automatic. She can start the skill by typing `/claude-api` in Claude Code.